`not_present` and `unclear` are two of the cell states defined by the tabular-review skill in the corporate-legal plugin of Anthropic's claude-for-legal repository. The first means the document was read and the clause is not there, and Claude is to use it only when confident that the subject matter isn't addressed. The second means something is there but cannot be classified confidently, which covers ambiguous drafting, a partial clause or conflicting provisions.